A full-stack developer, Ilya, needs a field renamed in both his API and his frontend, which sit in separate GitHub repositories. He is away from his desk and has only his phone, then later a borrowed browser.

A Claude Code cloud session handles this, since Claude clones the repositories itself on cloud infrastructure. With GitHub connected and an environment created, Ilya opens the Code tab in the Claude mobile app or goes to claude.ai/code, then uses the repository selector below the input box to pick a repository. He adds both repositories so Claude works across them in one session.

The browser layout can differ. When the input box at claude.ai/code sits in the middle of the window, he opens the folder menu, which is the first control under it, and then the **Repositories** submenu.